**The tab picture that vanishes from later calls**

While reading logs from his TypeScript Agent SDK app, Kenji sees that Claude chose a browser-tab picture when it first published a hiking route page but sent none on the next update. He suspects a bug and considers adding one back himself.

This is the expected use of the `Artifact` tool, which publishes local `.html` or `.md` files as hosted pages. Its `icon` field takes one short generic word, such as `chart` or `map`. Claude includes it on a first publish and omits it on an update, which keeps the stored icon.

```json
{ "file_path": "route.html", "icon": "map" }
```

The similar-looking `favicon` field is deprecated, and Claude leaves it out. In Agent SDK sessions the tool is off by default, and publishing requires every artifacts availability condition, which sessions using an API key don't meet.